To keep developers from launching Claude Code with `--dangerously-skip-permissions`, a Claude Enterprise admin sets `permissions.disableBypassPermissionsMode: disable`. Turning off auto mode across the organization is done with `disableAutoMode: disable`, and requiring Claude Code to run in sandbox mode is done with `sandbox.enabled`. On Claude Console/API these restrictions cannot be configured through a native UI; they have to reach developer machines through tools such as Jamf, Intune, Ansible or Puppet.